Forecasting spend on Claude Haiku 5.5 from last month's Claude Haiku 4.5 logs gives the wrong answer for two reasons. The same text registers as more tokens in `usage` fields and in token counting results, and Claude Haiku 5.5 has its own prices, which are higher for long prompts. A sound forecast for Messages API traffic applies those prices to freshly measured counts. Fresh counts come from token counting with `model` set to `claude-haiku-5-5`.